`sessions->create` is the PHP SDK call on `$client->beta` that attaches a GitHub repository in Claude Managed Agents (beta). The repository is a session resource and is not part of the agent. The call references an existing agent and environment by ID, enables `asyncTools`, attaches a vault (a store of MCP server credentials) and lists the repository in `resources`.

```php
$session = $client->beta->sessions->create(
    agent: $agent->id,
    environmentID: $environment->id,
    asyncTools: ['type' => 'enabled'],
    vaultIDs: [$vault->id],
    resources: [
        [
            'type' => 'github_repository',
            'url' => 'https://github.com/org/repo',
            'mount_path' => '/workspace/repo',
            'authorization_token' => 'ghp_your_github_token',
        ],
    ],
);
```